**Q: Someone told me the Zoom whiteboard plugin for Claude has dedicated tools for things like brainstorming and meeting recaps. True?**

Yes. Zoom Whiteboard for Claude, a plugin in the Claude marketplace, includes creation tools named for three specific uses. Brainstorming has `create_a_whiteboard_for_brainstorming`. Meeting summaries, the recaps you mention, have `create_a_whiteboard_for_meeting_summary`. The third use is strategy analysis, served by `create_a_whiteboard_for_strategy_analysis`. Each of the three creates a whiteboard in Zoom, with the purpose stated at the end of the tool's name. They sit alongside the plugin's two other creation tools, `create_a_whiteboard` and `create_a_whiteboard_by_script`, whose names are not tied to one use.